The same 100,000 tokens cost different amounts to cache depending on duration. At Claude Opus 5.5's $4.00 per million input price, a 5-minute write (1.25x) comes to $0.50 and a 1-hour write (2x) to $0.80. A cost calculation needs the counts separated, and the Claude API reports them that way in `usage.cache_creation`. This Python code guards against that object being empty:

```python
cache_writes = usage.cache_creation
writes_5m = cache_writes.ephemeral_5m_input_tokens if cache_writes else 0
writes_1h = cache_writes.ephemeral_1h_input_tokens if cache_writes else 0
write_cost = (writes_5m * 1.25 + writes_1h * 2.0) * 4.00 / 1_000_000
```